**IEChooser**

IEChooser is the Windows tool that the debug command of Anthropic's `claude-for-msft-365-install` plugin uses to open devtools on the Claude Office add-in when Office runs on the IE11/Trident engine, as in legacy Office 2019/2021 perpetual. Start it from an admin PowerShell:

```powershell
& "C:\Windows\SysWOW64\F12\IEChooser.exe"
```

It shows a list of pages, from which you pick the add-in's. An empty list means the task pane isn't open yet; open it, then refresh IEChooser.